MCP App instance supersession, the pattern that keeps only the newest copy of a widget active in a Claude conversation, builds on an MCP App that is already set up. It assumes the developer has registered a UI resource, registered a tool, and created an `App` instance from `@modelcontextprotocol/ext-apps`. Developers who haven't done this can start with the ext-apps SDK Quickstart. In TypeScript, the `App` instance looks like this:

```ts
import { App } from "@modelcontextprotocol/ext-apps";

const app = new App({ name: "cart-demo", version: "1.0.0" });
```